On the train, a backend developer started a coding session in her browser, and at her desk she wants to carry on in the terminal. Her coworker has a different annoyance: when his AWS sign-in is needed again, he wants to see what the refresh step is printing.

Both were handled in Claude Code 2.0.24. For the developer, that release added support in Claude Code Web for Web -> CLI teleport, which brings a session from the web to the command line. Later releases refined it: 2.0.41 made teleporting a session from web set the upstream branch automatically, and 2.0.47 improved error messages and validation for `claude --teleport`.

For the coworker, who uses Claude Code on Bedrock, version 2.0.24 began displaying the `awsAuthRefresh` output when auth is required.